**Maximum kept length of `name` and `description`**

`name` (`Name` in C# and Go) on a workflow run or phase is kept to 64 characters, and `description` (`Description`) to 256. The Claude Managed Agents server (beta) shortens longer text to those lengths. A workflow run is one execution of a program that an agent writes to run many agents, and phases are the stages within it, such as "Read the contracts". Both lengths apply to runs and phases alike.